Customer support and coding mark the two ends of the range of agent scenarios in which Anthropic says its model outdoes competing AI agents. The company describes the model as more advanced than other agents across that range and calls it the leading model for AI agents. Anthropic makes this claim for Claude, without specifying a version, on its solutions page for AI agents.